Most visitors to a theatre's box-office helper only ask about running times, and seat booking opens once they choose a show. Wanting a tool-free opening, the developer sets `defer_loading: true` on every entry in `tools` for Claude Haiku 5.5.

That setup can get a 400 from the Claude API, because deferring all tools is not a safe starting point. If a conversation may ever use tools, at least one non-deferred tool should be declared from the first request.

Adding the regular tool later is no remedy. Claude Haiku 5.5 has preserved thinking, which checks each `thinking` block against the system prompt, tools and messages that preceded it, so a regular tool must never be appended mid-conversation. Choose something that works from the outset, such as a show-listing tool, and send it without `defer_loading`. The booking tools can stay deferred while they may not be ready.